Usage and cost reporting for a Claude Enterprise organization begins with the primary owner, who enables the Analytics API in claude.ai and afterward creates a key in the same place. When the report must span the child organizations of a parent organization, the key has to be created at the parent level. In both cases, the key sent to the beta Usage and Cost Analytics API carries the `read:analytics` scope.